To have Claude Code continue working after your laptop is shut, while you check in and steer from any device, the work has to run somewhere other than your machine. That is what a cloud session does: it uses a cloud VM, and the VM begins with a fresh clone of your repository. The trade-off comes from that clone. Pushed content, the repo's `CLAUDE.md` included, is within Claude's reach there, and anything that exists only on your computer is not.